**Q: My users keep running short of room for Cowork's working files. Can I give them a bigger disk, and will resizing wipe what they already have?**

You can, and their files stay. Claude Desktop v19.9903.0 (2026-12-10) added `coworkVmDiskSizeGB` for third-party (3P) deployments. It sets the size of each user's disk for Cowork's working files, and it takes a size from 10 to 100 GB. If you leave it unset, the size is 10 GB. An existing disk keeps its files and grows at the next start, on one condition: the computer needs 5 GB free. If you set the key to 40 and one user's disk doesn't grow, check the free space on that computer first.